**Undoing a CA change on an Agent Proxy VM**

Reverting a certificate authority (CA) change on a VM running Claude Code's self-hosted Agent Proxy takes two actions: rename every `-old` file in `/etc/agent-proxy` over its newer counterpart, then restart the proxy. Those backups exist because of how the new files were installed. After all runners trust the new CA, root copies them in with the command below, then restarts and checks the proxy. Repeating the copy overwrites the backups, so it must be done a single time.

```bash
cp -a --backup=simple --suffix=-old
```